**Effort on Claude Fable 5.2, Claude Sonnet 5.5 and Claude Haiku 5.5**

Effort is the control to lower when you want less adaptive thinking from Claude Fable 5.2, Claude Sonnet 5.5 or Claude Haiku 5.5. Adaptive thinking, where Claude determines per request whether to think and for how long, is generally steered with effort and with the prompt. On these three models, however, a prompt doesn't reliably reduce thinking, so lower the effort level.